**How does the egress gateway know which sandbox a request came from? Our network team asks because they rewrite pod source addresses. This is self-hosted Claude Managed Agents on Kubernetes.**

It goes by the pod's address, so your network team's question matters. The egress gateway, `cma-egress`, is the proxy that carries sandbox traffic to the internet and inserts real secrets in place of placeholders. On Kubernetes it distinguishes one sandbox from another by the address of the sandbox's pod, which means those addresses have to arrive at the gateway exactly as they are. A cluster network that rewrites them breaks this, and the `--masquerade-all` option of kube-proxy is one setting that does such rewriting. The symptom to watch for is a `503` error on every request. When you see that pattern, address rewriting is the probable cause.